The agent behind a greenhouse-monitoring dashboard asks the developer's own code for soil-moisture readings. One evening the readings are sent back without any error, yet the agent never comments on them. The developer suspects they were dropped and starts writing retry logic.

Retries aren't needed. The session, on Claude Managed Agents (beta), had paused at its session budget, the spend cap set when it was created. A paused session still accepts events that settle work in progress, such as `user.tool_result` and `user.custom_tool_result`. It records the result but triggers no new model request, so the session remains paused at its budget. In a session with async tools, the status can return to `running` after a tool result, still with no model request, before going idle with `budget_reached`. Changing or removing the budget with a session update resumes the paused work.